Someone who needs a press release, a landing page or a case study drafted with formatting specific to its channel, along with search engine optimization (SEO) recommendations, has a single command for the job in Claude's Marketing plugin. Blog posts, social media and email newsletters are handled by the same command. Its name is `/draft-content`.